Over two years, a payments company's engineering group has joined several special programs with Anthropic, and nobody has a single list of them. Now the owner of an internal code-review bot wants to add one more layer of safeguards and wonders whether anything will clash.

The concern is valid. Enterprise Frontier Safeguards (EFS), a beta on Claude Platform that is set up in the Claude Console, can't be combined with some Anthropic access programs. The way to settle it is to gather the programs that each of the company's organizations uses and tell the Anthropic account team or Anthropic support.

One pairing is explicitly allowed: EFS can be combined with the Cyber Verification Program. If the company's security engineers use that program, it doesn't stand in the way of EFS.